The use case for end-customer zero data retention (ZDR) is a company running requests from its eligible customers on Claude models that require data retention. Only some companies can offer it. When Anthropic's Verification Portal shows no terms, the company asks its account team whether it can offer ZDR, which terms apply, and how to accept them. A company without an account team puts those questions to the Anthropic sales team at https://claude.com/contact-sales.